**Questions and answers: the people in a life sciences AI pilot**

The answers below follow Anthropic's Enterprise AI Transformation Guide for Life Sciences, which contains a readiness self-assessment called the Life Sciences AI Adoption Index and a 90-day pilot roadmap.

*How does the Index judge whether staff will accept AI?* Its change management dimension is lowest where scientific skepticism or IT friction stalls initiatives. In the middle, adoption is mixed and scientists use AI tools inconsistently. At the top, change management is proven, and researchers and compliance teams show high trust.

*Does it consider how departments work together?* Yes. Cross-functional collaboration begins with R&D, regulatory and manufacturing operating in silos. Regular cross-functional meetings with emerging shared goals mark the next level, and the highest is integrated teams spanning discovery, clinical, CMC (chemistry, manufacturing and controls) and regulatory affairs.

*Who should use the pilot first?* In Days 1–30, the roadmap calls for recruiting respected scientists and regulatory specialists as first users and champions. A few thoughtful skeptics belong in the group, and all of them get a direct line to the project team.

*What should those users be asked?* Structured feedback sessions in Days 31–60 capture three things: what users route around, what surprises them, and what they would protect if the tool vanished tomorrow. Over the same weeks, the team gathers audit trails, review evidence and change documentation into a validation record, which avoids rebuilding it afterward.

*What happens to champions after the pilot?* During Days 61–90 they seed a center of excellence, together with the validation practices already proven, so that the second wave starts faster than the first. Demand from other functions, arising from showcases, guides the queue of next use cases, and whatever did not earn its place is sunset.